Claude Opus 4.6 arrived on February 5, 2026 with two changes for Claude API code. First, the model does not support prefilling assistant messages, meaning that a request cannot supply the start of Claude's reply for the model to continue. Second, manual thinking, configured with `type: "enabled"` and `budget_tokens`, was deprecated for this model. Anthropic presented Opus 4.6 at launch as its most intelligent model for complex agentic tasks and long-horizon work.